**`client.messages.create` for the tool-result follow-up (Claude Sonnet 5.5, Python SDK)**

The follow-up `client.messages.create` call in the Claude Cookbook notebook "Extended thinking with tool use" delivers tool results to Claude Sonnet 5.5. It repeats the first request's model, output limit, adaptive thinking setting, effort and tool definitions. Only `messages` differs: it now holds `full_conversation`, the history with the user message, Claude's unchanged turn and the tool results.

```python
MODEL_NAME = "claude-sonnet-5-5"
MAX_TOKENS = 16000
EFFORT = "xhigh"

response = client.messages.create(
    model=MODEL_NAME,
    max_tokens=MAX_TOKENS,
    thinking={"type": "adaptive", "display": "summarized"},
    output_config={"effort": EFFORT},
    tools=tools,
    messages=full_conversation,
)
```